Tomasz maintains a generic wrapper that builds every request as a resource path followed by an ID. He wants it to check whether his organization has the Compliance API turned on, and he has spent twenty minutes hunting for an ID to put at the end of the URL.

No such ID is needed. In the Claude API, Compliance Settings is a singleton resource, meaning each organization has exactly one. With only one to choose from, the Get Compliance Settings endpoint is addressed without an identifier, and the whole path is:

```
GET /v1/organizations/compliance_settings
```

His wrapper should treat this call as a special case and append nothing. The response carries a `state` field that reflects whether the Compliance API is enabled for the organization.